A 20-second limit on one Claude API call is far shorter than the default in the beta Anthropic Rust SDK, which times requests out after 10 minutes. To apply that limit to a single request, add it ahead of `.await`:

```rust
let message = client.messages().create(params).timeout(Duration::from_secs(20)).await?;
```

When every request should get a different default, such as one minute, set it while building the client:

```rust
let client = ClientBuilder::from_env().timeout(Duration::from_mins(1)).build()?;
```

In both places the method is `timeout()`, and it takes a `Duration`.